**Q: I'm designing the backend for a Zoom CoBrowse SDK integration. My plan is to keep it thin, mostly issuing tokens and routing, and to leave session creation to the SDK. Is that sound?**

Yes, that matches the advice in the troubleshooting guide of the cobrowse-sdk skill, part of the Zoom plugin for Claude. The guide says to keep server responsibilities narrow and names three of them: token minting, optional auditing, and routing. It also warns against inventing "session creation" semantics that the SDK already owns. In the flow it describes, the customer's start/share action creates the PIN and session and the agent joins with that information, so an "agent creates session" endpoint on your server is the kind of thing to avoid.